**Q: If I revoke an API key through Anthropic's Organization API, I can still bring it back later with the enable call, right?**

No. In Anthropic's beta Organization API, the Revoke API Key endpoint turns a key off for good, and this can't be undone:

```
POST /v1/organizations/api_keys/{api_key_id}/revoke
```

The reversible option is disabling. `POST /v1/organizations/api_keys/{api_key_id}/disable` keeps a key off until it is enabled again, and `POST /v1/organizations/api_keys/{api_key_id}/enable` turns a disabled key back on. The paths differ only in their last segment, so check it before sending the request. Use `/disable` when you may want the key again, and `/revoke` only when the key should stay off permanently.